**Same agent name in two .claude directories: which does Claude Code use?**

*Root `.claude/` and a subproject's `.claude/` define an agent with the same name. Who wins? And where does a workflow land when I save it?*

The closest one wins. Since Claude Code 2.1.178 (June 15, 2026), when names collide across nested `.claude/` directories, the definition nearest to your working directory is used. The rule covers agents, workflows and output styles. Working inside the subproject therefore gives you the subproject's agent.

Saving follows similar logic: a project-scope workflow save targets the closest `.claude/workflows/` directory that already exists. Skills are handled differently, since a clashing nested skill is listed as `<dir>:<name>` and both remain available.